**Troubleshooting: missing or lost memory in Managed Agents self-hosted sandboxes**

These entries apply to Claude Managed Agents (beta) sessions that attach memory stores and run under the SDK's `EnvironmentWorker` (Python, TypeScript or Go), which syncs each store with a directory under `/mnt/memory/`.

**An edit succeeded, then the file showed different content.** The file also changed in the store after the previous sync. Conflicts are settled for the store, so the worker overwrote the local copy and logged a warning. `write` and `edit` report no error here. Have the agent re-read the file and apply the change again.

**`write` or `edit` returns a tool error under a memory directory.** The store is attached with `access: "read_only"`. This refusal is the only kind of memory error delivered to the agent. Using the session's `secret` against the memory-store endpoints is no workaround, since they reject those writes, and nothing from the directory is uploaded.

**A `bash` command changed a read-only memory file, but the store is unchanged.** Shell edits are permitted locally and never sync. They last until the next remote change replaces them.

**The work item fails for a session with stores.** Check whether the item's `secret` reached the worker. While memory support is on, a missing secret fails the item instead of starting a memory-less run. In a per-session container, forward `ANTHROPIC_WORK_SECRET`.

**A deleted file is still in the store.** Look at `memory_sync_deletions` (`memorySyncDeletions`, `MemorySyncDeletions`). Under the default `"enabled"`, removal waits for a later sync to confirm that the file remains gone. `"log_only"` just logs, and `"disabled"` never deletes. The option has no effect on uploads or downloads.